**How to Try the Experimental Advisor Tool in computer-use-best-practices**

The advisor tool in the computer-use-best-practices quickstart (Anthropic's claude-quickstarts repository) lets the executor model, the one carrying out the task, consult a more capable advisor model for strategic guidance mid-generation. The advisor is Opus by default. The README marks the tool as experimental and says it is not a general recommendation: test it on your own workload to see whether the quality gain justifies the extra cost and latency.

1. **Enable it.** Set the field in `config.toml`, or use the environment variable `CU_ENABLE_ADVISOR_TOOL=true`. It is a first-party-only beta feature, so enabling it with `provider != "anthropic"` raises a `ValueError` at startup.

   ```toml
   enable_advisor_tool = true
   ```

2. **Know where it runs.** No definition exists in `computer_use/tools/`, unlike every other tool in the demo. The advisor runs entirely on Anthropic's side and has no client-side `execute()`. The loop declares it in the `tools` array, appends an advisor-usage section to the system prompt covering timing and how to weigh the advice, renders the advice in dim text, and round-trips the result blocks on later turns.

3. **Set the limits.** `advisor_model` picks the advisor and `advisor_max_uses` caps calls per request. Once `advisor_max_conversation_uses` is reached, the loop drops the advisor and strips its result blocks from history, because the API rejects orphaned results.

4. **Adjust reminders.** After every `cfg.advisor_reminder_interval` turns without an advisor call, a short reminder is appended to a tool result.

5. **Review caching.** `advisor_caching` controls advisor-side prompt caching. The README puts break-even at roughly three advisor calls per conversation, so the `"5m"` default suits an agent loop.

6. **Watch the tokens.** Each advisor call adds one row to the per-turn `[usage]` line, showing advisor tokens, which are billed separately from the executor's.